**I called the Claude Tag channels endpoint expecting every channel in our Slack workspace, but a bunch are missing. Is this a bug?**

No, that is the intended behavior. `GET /v1/organizations/claude_tag/slack_channels`, the List Slack Channels endpoint in the Claude API's beta Claude Tag organization API, returns only channels that have been set up. A channel that exists in Slack but is not set up does not appear in the results. The complete list of a workspace's channels is held by Slack, so get it from there if you need it. If channels you know are set up also seem absent, check whether `next_page` in the response is non-null, because more results may be waiting on later pages.